Go code that reaches remote MCP server tools through the Claude API should move off the MCP client beta constant ending in `2025_04_04`, since that one is deprecated. Its replacement is `anthropic.AnthropicBetaMCPClient2025_11_20`. This typed constant stands for the beta flag that switches on the MCP connector, the feature where Anthropic connects to the MCP server for you. As a string, the flag is `mcp-client-2025-11-20`, sent on `client.beta.messages.create(...)`.